# Design note: budgeting first-turn latency for MCP servers

In a Claude Agent SDK application, the time before the first turn begins depends on the Model Context Protocol (MCP) servers that are configured. The setting behind the longer waits is `MCP_TIMEOUT`, 30 seconds by default. To estimate the delay, classify each server by the first of these questions that fits.

**Is it an HTTP or SSE server with a cached tool list?** Budget nothing. The first turn opens with the cached tools and does not wait for the connection.

**Does it provide the `permissionPromptToolName` tool?** Budget up to `MCP_TIMEOUT`. The cached HTTP or SSE case above is the exception.

**Is it a stdio, HTTP, or SSE server in `options.mcpServers`?** The turn is held until the server either connects or fails, with the connection timing out after `MCP_TIMEOUT`.

**Is it an in-process SDK server in `options.mcpServers`?** An SDK server executes inside the application. The turn waits until it has connected and listed its tools. Here `MCP_TIMEOUT` applies to each connect attempt.

**Does it come from a plugin or a settings file such as `.mcp.json`?** Its wait depends on what else is configured. When `options.mcpServers` includes a stdio, HTTP, or SSE server, the first turn waits up to `MCP_TIMEOUT` for the plugin or file server as well. Without one, the wait is 2 seconds at most.

That last rule couples two places in the configuration. Adding a single HTTP server to `options.mcpServers` raises the ceiling for an uncached `.mcp.json` server to 30 seconds under the default. An in-process SDK server does not trigger the longer wait, because the condition covers only stdio, HTTP, and SSE servers.